**I've always assumed my SSH sessions in Claude Desktop's Code tab get stopped if I leave them idle in the background. Still true? WSL too?**

That assumption is out of date. In Claude Desktop v2.110.0 (2026-09-15), Code sessions over SSH and in WSL were changed to keep running when left idle in the background instead of being stopped. That release also fixed a related problem: those SSH and WSL sessions had been stalling for up to 10 minutes after each reply while the desktop app was closed or the computer was asleep. If you saw either the stopping or the long stalls on an older build, v2.110.0 is the version that addressed both.